Datadog's team, which built the Temper kernel, has a recommendation on what an agent should actually emit: specs, not code, for control logic, and proof carrying for arbitrary code. Compilation and proof belong outside the large language model (LLM), in the team's view. The spec (specification) is handed to a deterministic kernel, so that the artifact that gets verified is the artifact that runs.